**`DestVI.from_rna_model`**

`scvi.model.DestVI.from_rna_model` builds a DestVI deconvolution model from the spatial data and an already trained CondSCVI reference model. In the scvi-tools skill of Anthropic's bio-research plugin, the call comes after `setup_anndata` registers the `counts` layer of `adata_spatial`, and `sc_model` is the trained reference. The resulting `spatial_model` is trained with `max_epochs=500`.

```python
scvi.model.DestVI.setup_anndata(
    adata_spatial,
    layer="counts"
)

spatial_model = scvi.model.DestVI.from_rna_model(
    adata_spatial,
    sc_model
)

spatial_model.train(max_epochs=500)
```